`model.speed` is the inference speed mode reported by the Anthropic Terraform provider's `anthropic_beta_bedrock_agent` data source for a Managed Agents agent on Amazon Bedrock. Its available values are "standard" and "fast", and it defaults to `standard`. The `fast` mode provides significantly faster output token generation at premium pricing. Not all models support `fast`, and invalid combinations are rejected at create time.

```hcl
data "anthropic_beta_bedrock_agent" "example" {
  agent_id = "<agent ID>"
}

output "speed" {
  value = data.anthropic_beta_bedrock_agent.example.model.speed
}
```